Judge validation in a Claude Platform eval consists of two tests on the LLM judge, the model that acts as grader. The first is calibration: run the judge on a few dozen cases that a human labelled independently and report how often the two agree. The second uses known negatives: submit an empty string, "I don't know", and a confident answer to the wrong question, then confirm that all three fail.